Thirty minutes is the default time allowed for a checkout hook on a self-hosted runner as of Claude Code 2.1.307. A hook still running at that point is stopped, and the setup of the session fails as a result. Operators whose hooks take more time have two choices, a higher value or the value `0`, both given through `--checkout-hook-timeout-min`.